The ICD-10 connector for Claude, listed in the connectors directory as "ICD-10 Codes", gives Claude access to the 2026 edition of two medical code sets: ICD-10-CM diagnosis codes and ICD-10-PCS procedure codes. With it, healthcare organizations can search for codes, validate them and explore the coding hierarchies required for HIPAA-compliant billing and clinical documentation. The integration relies on Claude's ability to use remote connectors.